The version content endpoint of the Claude Enterprise Plugins API downloads a plugin version's files for review:

```
GET /v1/organizations/plugins/{plugin_id}/versions/{version}/content
```

In an organization that uses a customer-managed encryption key, this download depends on the key. When the key is unavailable, it returns `400` with `cmek_key_disabled` or `cmek_key_network_blocked`, and `503` is possible too. A read of the same version normally still succeeds, with its five encrypted fields returned as `null`.